A business owner who wants to reach financial data, check what is due, and prepare bills for secure payment while chatting with Claude can do so by linking the account that holds those bills. The Claude marketplace plugin that makes this link for Melio accounts is called Melio, and its page is claude.com/marketplace/plugins/melio. The bills are set up for payment in Melio itself.